**Which invoice will EFS show up on, Anthropic's or our cloud provider's?**

Your cloud provider's. Anthropic doesn't charge for Enterprise Frontier Safeguards (EFS), which is in beta on Claude Platform. The costs come from the cloud resources you supply for it, and your provider bills you for:

- storage
- reads
- writes
- key operations
- network transfer, where applicable

This holds whether the bucket is on Amazon S3 or Google Cloud Storage. When you estimate the transfer line, account for the fact that Anthropic reads and writes the bucket from its own regions, which can affect that cost. Pick the cloud account and region before setup begins.